**Quitting Claude Desktop completely to fix Code tab authentication**

A complete quit of Claude Desktop is the step to take when the Claude Code CLI works but the **Code** tab in the desktop app returns `Error 403: Forbidden` or another authentication failure. Closing the window is not the same thing and does not count as this step; the app itself has to be quit. Once it has quit, open it again and sign in again.